Being unable to create an `environment_variable` credential, or a session that carries a `github_repository` resource, is normal on a self-hosted Claude Managed Agents server whose settings haven't been touched since installation. Each operation depends on a feature that starts out off: the credential on environment variable credentials, the session on Git repositories. Configure the ones the application needs ahead of creating its agents.